# Self-check quiz: Claude Code tools that involve you directly

Decide whether each statement about Claude Code's built-in tools is true or false, then read the answer.

**1. A single request is enough for `EndConversation` to end the session.**
False. You ask Claude to end the session and then confirm. The tool has one other use, which is ending a session in rare cases of sustained abusive input.

**2. `propose_skills` shows proposed skills for you to review.**
True. It displays a card of proposed skills, and you review them and save them to your claude.ai account.

**3. `propose_skills` is present in every Claude Code session.**
False. It is available in some Projects and cloud Cowork sessions.

**4. `Read` opens any file without asking, whatever the mode.**
False. The tool reads file contents, but in Manual mode it asks before reading most files that lie outside your working directories.

**5. `ExitPlanMode` leaves plan mode without showing anything.**
False. It presents a plan for approval and exits plan mode. Its counterpart, `EnterPlanMode`, has Claude design an approach before coding, in plan mode or a sidebar.

**6. The places that control when Claude asks first all refer to tools by name.**
True. Permission rules in your settings, hooks and a subagent's tool list decide which tools Claude can use and when it asks. Names such as `Read` are the exact strings used in permission rules, hook matchers and subagent tool lists.